**Worked example: which model does a new Claude Code session start on?**

Priya belongs to a Claude Enterprise organization and uses Claude Code v2.1.196 or later in the terminal, authenticated with the Anthropic API. Her admins set an organization default model in the claude.ai admin console, and they set another default on a custom role she holds.

**Step 1: resolve Default.** The role default outranks the organization-wide one, so the Default row in `/model` shows the role's model, labeled Org default. Had Priya held two roles with different defaults, the most capable model would apply.

**Step 2: she has a saved model.** Her user settings contain:

```json
{
  "model": "opus"
}
```

With override off, this value wins, because the organization default is a starting point and not a restriction. A `model` value in project or local settings, or one saved through `/model`, would win in the same way.

**Step 3: admins turn override on.** The organization default now takes precedence over `model` in user, project and local settings, so Priya's new sessions begin on the default. She can still pick `opus` in `/model`, but it holds for the current session only. While her selection differs, `/model` shows:

```
Your organization's default (<model>) applies on restart
```

**Step 4: she launches with `--model opus`.** The new terminal session starts on `opus` even with override on. The `ANTHROPIC_MODEL` environment variable, a `model` value in managed settings, and one supplied through `--settings` also beat the organization default whether override is on or off.

**If admins want Opus unavailable,** neither the default nor its override does that. They need organization model restrictions or the `availableModels` allowlist.